`ant apply` is a command of the `ant` CLI, the command-line tool for the Claude API. It supports managing Claude Managed Agents resources as code: agents, environments, and other resources of that kind are kept as files in your repository, where they can be version-controlled. An agent, for example, might live in a file such as `./agents/summarizer.md`. Once `ant apply` has run, the IDs of the resources can be looked up in `claude-lock.json` and passed to other `ant` commands.